**Q: I already define an `Order` type in my code. Must I hand-write a matching JSON schema to get Claude's answer in that shape?**

No. Typed structured output helpers, listed among the Messages API features, are SDK helpers that build the JSON schema from a type in your code and then parse Claude's response into that type.

Two related features are easy to confuse with them. Structured outputs is the feature that makes Claude's response follow a JSON schema that you give. Strict tool use, in the Messages API, targets something else: it makes the inputs Claude sends to a tool follow that tool's JSON Schema. Pick by what needs the shape. For the answer itself, use structured outputs or the typed helpers. For tool arguments, use strict tool use.